Not every IAM action on Claude Platform on AWS can be tied to a workspace ARN. Listing workspaces is scoped to the account, and a workspace ARN specified for it does nothing. API key authentication has its own action, which has no route and no workspace binding. Both call for the wildcard resource, so a policy for an API key caller adds the second to the statement already holding the first: `aws-external-anthropic:CallWithBearerToken` beside `aws-external-anthropic:ListWorkspaces`.

```json
"Action": [
  "aws-external-anthropic:CallWithBearerToken",
  "aws-external-anthropic:ListWorkspaces"
],
"Resource": "*"
```